**Q: I thought MCP clients could host tasks too, so a server could poll my client on a slow sampling request. Has that changed?**

Yes. SEP-1686 permitted Model Context Protocol (MCP) clients to host tasks for elicitation and sampling, in part to avoid coupling tasks to tool calls. SEP-2663, the Tasks Extension proposal created on 2026-04-27, removes those client-hosted tasks. The reason is SEP-2260, which makes any unsolicited server-to-client request invalid. With a client-hosted task, the server would have to poll the client, and every such polling request would be unsolicited by definition, so the pattern can no longer be expressed. SEP-2663 has Final status and omits later protocol changes, which the current MCP specification and its changelog cover.